**Claude's questions during conversational skill creation**

Conversational skill creation has a stage in which Claude asks questions before building the skill, a playbook for a specific workflow. Some concern concrete usage, such as "Can you give examples of when you'd use this skill?" Others concern process, such as "What makes output good for this type of work?" Answer with enough detail that someone capable but unfamiliar could follow your approach.